"We have two substitutes lined up, so I deleted the apology screen," says a developer of a crime-fiction plotting app. A week later, a writer gets an empty panel.

Server-side fallback, a Claude API beta enabled with the header `server-side-fallback-2026-07-01`, passes a refused request to another model, but it doesn't promise an answer. Every model in the chain can decline. The response then has `stop_reason` set to `refusal` and one `fallback` content block for each handover. Its `usage.iterations` looks the same as on a rescued turn: `message` entries for models that declined, followed by `fallback_message`.

That last entry therefore proves only that a fallback model ran. The app needs its apology screen back, triggered by the stop reason. In Python, on the parsed JSON:

```python
declined = response["stop_reason"] == "refusal"
```